**Q: C# exception names for Claude API errors?**

Every class in the C# SDK carries an `Anthropic` prefix:

- 400: `AnthropicBadRequestException`
- 401: `AnthropicUnauthorizedException`
- 403: `AnthropicForbiddenException`
- 404: `AnthropicNotFoundException`
- 422: `AnthropicUnprocessableEntityException`
- 429: `AnthropicRateLimitException`
- 500 and above: `Anthropic5xxException`
- network failure: `AnthropicIOException`

The base class is `AnthropicApiException`. A few names differ from what you might guess after using the Python SDK for the Claude API. The 403 class says "Forbidden" where Python has `PermissionDeniedError`, the 401 class says "Unauthorized" where Python has `AuthenticationError`, and server errors are `Anthropic5xxException` where Python has `InternalServerError`.